**Q: I've been keeping our CLAUDE.md out of git because I figured it's a personal tool config for Claude Code. Is that right?**

For the project-level file, no. The CLAUDE.md that sits in the root directory of your project is meant to be shared with the team, and you can and should commit it to version control. That way your teammates benefit from the same description of the stack, commands and code style when they start their own Claude Code sessions, since Claude Code reads the file automatically each time.

Anything that really is personal has a different home: the user-level CLAUDE.md in your configuration folder, which is only for you. Move your own preferences there and commit the one in the project root.